The operations manager of a small logistics firm has one free afternoon and no approved budget. She would like to test whether Claude can work with her company's live business data before she asks anyone for money or engineering time.

CData Connect AI, a managed platform that connects Claude to 350+ enterprise data sources, makes two statements in its Claude marketplace listing that bear on her situation. On time, it says any source can be set up in minutes. On cost, it says users can get started free. The sentence on the listing reads: "Set up any source in minutes and get started free." Both points are the listing's claims about CData Connect AI. To try it, she can open claude.com/marketplace/plugins/cdata-connect-ai and use the "Add to Claude" option.